**I'd expect `/write-query` to always run the SQL the moment it's written. Is that how it works?**

No. The last step of the `/write-query` skill in Anthropic's Data Analyst plugin is an offer, and it has a condition. If a data warehouse is connected, the skill tells Claude to offer to run the query and analyze the results. You are free to run it yourself instead, and in that case the query is ready to copy-paste. Either way, the workflow has Claude present the complete query before the offer to execute it.